An engineering manager at a logistics startup pays for her team's AI coding by the token and wants to know whether moving to the newer model would shrink the bill. Her developers leave long sessions running over large amounts of code.

Anthropic estimated that Claude Opus 5.5 costs about 40% less to run than Claude Opus 5 for typical workloads billed by token. That figure is an estimate for typical use, and the savings are not spread evenly. According to Anthropic's article on Opus 5.5 and context-heavy coding sessions, per-token customers see the greatest cost difference in longer-running, higher-context sessions. Anthropic said this kind of Claude Code session had become more prevalent over the six months before the article. Her team's long sessions fall in the group where Anthropic expects the gap between Opus 5.5 and Opus 5 to be largest.